Every product description that a furniture retailer generates with Claude gets saved to its catalog database. The developer wants each row to record which API call produced it, even though these calls succeed and no error object exists to inspect.

On a successful Claude API call, the request ID comes from the response. The Python SDK puts it on the top-level response object as `_request_id`:

```python
client = anthropic.Anthropic()

message = client.messages.create(
    model="claude-sonnet-5",
    max_tokens=1024,
    messages=[{"role": "user", "content": "Describe an oak side table."}],
)
print(f"Request ID: {message._request_id}")
```

TypeScript also uses `_request_id` on top-level response objects, and Rust offers `request_id()`. The route differs elsewhere: C#, Go, Java, and PHP expose the ID through their raw-response accessors, and the Ruby SDK exposes it through middleware.